To get one review from Claude Code Review with no subscription to later pushes, a developer comments on the pull request:

```
@claude review
```

To have later pushes reviewed as well, in a repository whose **Review runs** setting is **Manual** or **Once after PR creation**, the comment is:

```
@claude review always
```

From that comment on, each push adds cost. Where the setting is **After every push**, the `always` form makes no difference to per-push cost, since every push was already triggering a review.